An accountant turned founder is happy for his agent to read and edit files freely, but he wants to be asked before it runs any shell command.

The Claude Managed Agents built-in toolset, `{"type": "agent_toolset_20260401"}`, supplies 8 tools: `bash`, `read`, `write`, `edit`, `glob`, `grep`, `web_fetch` and `web_search`. In that bare form they are all set to `always_allow`. The launch-your-agent reference shows how `default_config` sets the baseline and `configs` adjusts individual tools, which gates `bash` behind approval:

```json
{"type": "agent_toolset_20260401",
 "default_config": {"permission_policy": {"type": "always_allow"}},
 "configs": [{"name": "bash", "permission_policy": {"type": "always_ask"}}]}
```

This entry goes in the agent's `tools` array. If he later decides that a tool should be off entirely, `configs` does that too, as in `configs:[{"name":"web_fetch","enabled":false}]`.